Getting a CA bundle into the proxy container of a Claude Enterprise MCP tunnel stack takes a mount that matches the deployment tool. Helm users declare it through `gateway.extraVolumes` together with `gateway.extraVolumeMounts`, while Docker Compose users add a bind mount, read-only, to the `mcp-proxy` service. The proxy's configuration fields, including the bundle's path, split the same way. With Docker Compose they belong in `config/mcp-proxy.yaml`, and with Helm they belong in `values.yaml` beneath `gateway.config`.